A contractor who watches his token use plans to set up a dozen automatic actions in Claude Code. He asks whether each one will take up room in the conversation the way written instructions do.

Hooks, the commands, endpoints or prompts that Claude Code fires on lifecycle events, have a low context cost. Their configuration or instruction lives outside the main context window. For command, `http` and `mcp_tool` hooks, the harness runs the handler itself. For prompt and agent hooks, the harness makes model calls with separate windows. In neither case is the hook's configuration loaded into the main conversation as instructions for Claude. Some output can still come back, such as a blocking hook's standard error, but the contractor's dozen definitions themselves stay outside the main window.